**Q: There's only one key in my JWKS. Surely Anthropic can work out which key signed the token without a key ID in the header?**

It won't try. Every JWT exchanged through Workload Identity Federation on Claude Platform needs a `kid` (key ID) in its header, and Anthropic rejects tokens that lack one, however few keys you publish. Presence alone isn't enough: the `kid` also has to match a key in the issuer's JSON Web Key Set (JWKS).

Configure your signer to add the header, and check that the same `kid` value appears on the key in your JWKS. A token signed with a key that isn't in the JWKS fails the exchange with a 401 `authentication_error`.